The **Turn on** button appears on a turned-off Security posture page in claude.ai only for Owners, Primary owners, and members whose custom role has **Owner access**. Everyone who can see the page gets no results and the message **Security Center is off**. Members whose only access comes from the **Security posture** row of a custom role get a notice in place of the button, telling them to ask an organization owner. Despite that wording, a Primary owner or a member with **Owner access** can turn it on too.